Writing tests for a property management company's Slack provisioning service, a developer needs to know which HTTP status to pair with each mocked error, and what the service should do with a code that it has never seen.

The Claude Tag API, in beta for Claude Enterprise organizations only, can put a code in `error.details.error_code` when one status has several causes. The codes group like this:

| Group | Status |
| --- | --- |
| Access errors, such as `api_key_scope_missing` | `403` |
| Settings and channel errors, such as `environment_archived` | `400` |
| `environment_not_found` | `404` |

`environment_not_found` belongs to the settings and channel group and is its one exception, so it merits a test of its own. For a code outside the documented list, the service should fall back to the HTTP status and handle the failure by that.